The front end of a tutoring app keeps a scratch buffer for each reply that a Claude Managed Agents session is still writing. Its author has added defensive code in case a reply gets announced twice, wiping the buffer, or stray fragments arrive after the finished reply.

Live previews, which a stream connection requests with the `event_deltas[]` query parameter, rule out both cases. A connection emits at most one `event_start` (the announcement of an upcoming event) per `event_id`, and the buffered event, meaning the complete message, is the last thing that connection delivers for that `id`.

The accumulate-and-reconcile pattern relies on this. Create an empty entry on `event_start`, append each `event_delta`'s `delta.content.text` under `(event_id, delta.index)`, then discard the preview and render the buffered `agent.message` with the matching `id`. Nothing more for that `id` follows on that connection.